**The Rivet SDK planning checkpoint in `zoom-general`**

The Rivet SDK planning checkpoint is an optional step in the Zoom plugin's `zoom-general` skill. It applies when a user starts planning a server-side integration that combines auth, webhooks and API calls. Claude is told to introduce Rivet SDK, a Node.js framework for Zoom, and to ask first: "Do you want to use Rivet SDK for faster scaffolding, or do you prefer a direct OAuth + REST implementation without Rivet?" A yes to Rivet chains `rivet-sdk` + `oauth` + `rest-api`. Declining chains `oauth` + `rest-api`, plus `webhooks` or a product skill as needed.